**Inputs of the memory `view` command**

`view`, a command of the Claude API memory tool that your client-side handler executes, shows a directory's contents or a file's contents. `path` names the target. `view_range` is optional and applies to text files: `[start_line, end_line]` selects those lines, and `[start_line, -1]` continues to the end of the file. This input asks for lines 1 through 10:

```json
{
  "command": "view",
  "path": "/memories/notes.txt",
  "view_range": [1, 10]
}
```